Autosheet, the Claude marketplace plugin that runs a spreadsheet agent in Google Sheets, handles authentication through OAuth. In that step, users grant access to their own Google Sheets. The condition for which files the plugin can work on is edit access: Autosheet works with any spreadsheet that the user can edit.